"Claude 101" is the companion course to "Introduction to Claude Cowork", the Claude Academy course about Claude Cowork. Its subject is using Claude across all surfaces, so its scope is wider than Cowork alone. The Cowork course lists it among the learning paths worth knowing about, together with "AI Fluency: Framework & Foundations" and "AI Capabilities and Limitations".